**How fast does an unlink take effect, and who pays for calls in flight?**

For Claude Platform OAuth Linked billing (beta), expect new requests that bill the customer to stop within about 10 seconds. That figure is typical, and it holds no matter who performed the unlink, whether it was you or the customer.

Requests already running at that moment aren't cut off. They run to completion, and the customer is billed for them. If a customer asks why a charge came from a request that ended after the unlink, one explanation is that the request had started before the connection ended.